A vineyard's harvest-planning agent touches three things: the built-in tools that run commands, an outside weather server, and a function the developer wrote to book picking crews. The developer has started sketching three separate gatekeepers, one for each.

Claude Managed Agents (beta, header `managed-agents-2026-04-01`) already has one mechanism for this, called permission policies. A permission policy decides which tool calls are allowed to run, and policies reach all three kinds of tool: the agent toolset (`agent_toolset_20260401`), MCP toolsets (`mcp_toolset`, the tools of a connected MCP server), and custom tools.

Three policy types exist. With `auto`, the server allows the call, denies it, or asks you. With `always_ask`, each call waits for approval. With `always_allow`, calls run without a check. The crew-booking function is a custom tool that the application runs itself, so the application checks each call's outcome before running it.